Two parties decide which models a Slack user can request from Claude. The starting list belongs to Anthropic, which manages the models on offer. The user's organization then applies its own settings, and those settings cut the list down further. What remains after both steps is the list of models available in Claude Tag, the feature that lets Team and Enterprise customers work with Claude in Slack. Individual plans (Free, Pro, Max, Ultra) and third-party deployments don't include Claude Tag or its model choice.